Ravi, a mobile developer, has just committed a Claude job to `.gitlab-ci.yml` and saved his key in the project settings. Nothing visible has happened yet, and he wants proof that it works before announcing it to the team.

Claude Code for GitLab CI/CD, currently in beta, can be tested in two ways once the job and the `ANTHROPIC_API_KEY` variable are both in place. Ravi can run the job manually from **CI/CD** → **Pipelines**. Alternatively, he can trigger it from a merge request (MR), which lets Claude propose updates in a branch and open an MR if needed.

The quick-setup job's rules match these pipeline sources:

```yaml
  rules:
    - if: '$CI_PIPELINE_SOURCE == "web"'
    - if: '$CI_PIPELINE_SOURCE == "merge_request_event"'
```